To see how the Canopy app renders, the coding agent saves a PNG of http://localhost:6174 and opens that file with the Read tool. A whole-page image or another viewport size takes one extra flag:

```bash
mkdir -p screenshots/issue-$ISSUE_NUMBER && npx playwright screenshot --full-page http://localhost:6174 screenshots/issue-$ISSUE_NUMBER/<name>-<hash>.png
mkdir -p screenshots/issue-$ISSUE_NUMBER && npx playwright screenshot --viewport-size="1280,900" http://localhost:6174 screenshots/issue-$ISSUE_NUMBER/<name>-<hash>.png
```

Leaving out both flags gives the basic screenshot command. These Playwright CLI instructions come from the Canopy build plan in Anthropic's archived riv2025-long-horizon-coding-agent-demo repository.